**After a config change, our Claude API agent's traces got shorter: it bundles work into fewer calls and barely says anything before acting. Is something broken?**

Look at whether the change reduced the effort value in `output_config: {effort: ...}`. What you describe matches the expected result of lower effort on a model that supports the parameter. The agent makes fewer tool calls, the calls it does make are more consolidated, it writes less preamble ahead of an action, and its confirmations are terser. Effort trades thoroughness for token efficiency, so those shorter traces are the efficiency side of the trade. If you want more thoroughness back, raise the value. `medium` is often a favorable balance, and `max` fits when correctness outranks cost.